The `description` of an Agent Skill does its job well when it meets two checks from the pre-sharing checklist. First, it is specific and includes key terms. Second, it covers both what the Skill does and when to use it. For a Skill that helps Claude fill in PDF forms:

```yaml
description: Fills PDF form fields from spreadsheet data. Use when the user needs to complete or update a PDF form.
```

The opening sentence gives the function, the next gives the occasion, and terms like "PDF form" and "spreadsheet" make it specific.